**When to omit `HTTPS_PROXY`, `HTTP_PROXY` and `NO_PROXY`**

`HTTPS_PROXY`, `HTTP_PROXY` and `NO_PROXY` belong in the `env` block of Claude Code's managed settings only when devices use a web proxy that the administrator manages. Managed settings are the system-level configuration that connects Claude Code to Claude for Government, where it is in early access. If devices connect directly, leave all three out entirely. Setting them to empty strings is not equivalent, because an empty value switches off a proxy that a user would otherwise use.